The ceiling signing key belongs to the policy owner in the openshell-policy design (`anthropics/claude-quickstarts`). A ceiling is the signed file that sets the most network access a kind of agent may have, so this key can change what a profile may ever hold. It never reaches any machine that runs agents. The same credentials table lists the Docker socket, which the OpenShell gateway and the operator hold. The socket grants everything on the host and never reaches a sandbox.